**Q: I'm building a release pipeline for our Claude plugins. What can an Enterprise Admin API key do with the Plugins API, and how much damage could a write key cause?**

`write:plugins` is the scope that your pipeline needs to upload plugins and new versions and to pick which version members are served. The same scope changes installation settings and deletes plugins, and deletion extends to members' personal plugins, so it grants more than publishing.

The counterpart, `read:plugins`, lets a key read plugins and their settings and download plugin files. `write:plugins` doesn't cover those read endpoints. If the pipeline also inspects existing plugins or downloads their files, put `read:plugins` on the key too.